**Setting a scope or resource indicator for token refresh**

A vault credential that refreshes its OAuth token for an MCP (Model Context Protocol) server can specify two extra values. The OAuth scope for the refresh request, with a limit of 8192 characters, is passed as `scope`. The OAuth resource indicator, with a limit of 2047 characters, is passed as `resource`. Neither is required. Both go inside `auth.refresh` when you create an `mcp_oauth` credential through `POST /v1/vaults/{vault_id}/credentials`, one of the Claude API's beta vaults endpoints.